During office hours, a bookkeeper reviews what an invoice-sorting agent wants to do; on weekends the same Ruby job runs with nobody present. Its developer needs one way to answer the agent's paused actions in both cases.

Claude Managed Agents takes the answer as a `user.tool_confirmation` event. When a tool-use event has `evaluated_permission == :ask`, the Ruby SDK code replies through `client.beta.sessions.events.send_`. The `tool_use_id` is that tool-use event's `id`, and `result` is `"allow"` or `"deny"`.

```ruby
if event.evaluated_permission == :ask
  client.beta.sessions.events.send_(
    session.id,
    events: [{
      type: "user.tool_confirmation",
      tool_use_id: event.id,
      result: approve(event) ? "allow" : "deny"
    }]
  )
end
```

The `approve` method is the developer's own code. It can ask a person or apply a rule. On weekdays it puts the question to the bookkeeper. On weekends the run is unattended, so it returns false and the call is denied. It should never allow every paused call.